Dmitri's agent builds a tidy HTML report on hotel occupancy, but the managers who asked for it in Slack only see a few lines of text. They want the report itself attached to their conversation.

The Claude Cookbook's Slack data analyst bot moves files out of a Claude Managed Agents session in two steps. It reads the bytes with the Anthropic Python SDK's beta call `client.beta.files.download(f.id).read()`, then posts them to the thread with `app.client.files_upload_v2`, where `app` is the Bolt for Python Slack app:

```python
outputs = client.beta.files.list(scope_id=session_id, betas=["managed-agents-2026-04-01"])
for f in outputs.data:
    if not f.downloadable:
        continue
    content = client.beta.files.download(f.id).read()
    app.client.files_upload_v2(
        channel=channel, thread_ts=thread_ts, filename=f.filename, content=content
    )
```

The `downloadable` check limits the loop to files that the agent generated. The `channel` and `thread_ts` arguments place each upload in the thread where the question was asked, under the name in `f.filename`.